A solo developer for a veterinary clinic group has the Zoom chat bot working. His remaining jobs are getting tokens, automating updates to the bot's help content, and running server-side follow-up when events occur. He wants to know where Claude's plugin guidance continues.

The `build-zoom-virtual-agent` skill, the Zoom Virtual Agent reference in the partner-built Zoom plugin (`anthropics/knowledge-work-plugins`), chains, or links onward, to four other skills in the plugin:

- contact-center, for Contact Center app/web/mobile patterns (`../contact-center/SKILL.md`)
- oauth, for OAuth app setup and tokens (`../oauth/SKILL.md`)
- rest-api, for API workflows for knowledge-base automation (`../rest-api/SKILL.md`)
- webhooks, for event-driven backend follow-up (`../webhooks/SKILL.md`)

His token work belongs with oauth, the content automation with rest-api, and the server-side follow-up with webhooks. The contact-center skill applies if the clinics later need Contact Center patterns.